20 questions that a team already asks, each paired with a known answer, make up the eval set used to test an agent in Atlan's Analytics Agent plugin. The user can save the set to Atlan Trident or keep it on the local machine. When someone asks to build evals, the skill that writes this set is `eval-generation`.